CLAUDE.md, the memory and instructions file of a Claude Agent SDK agent, provides context and guidance; it does not place hard constraints on data sources. The Claude Cookbook tutorial "The chief of staff agent" (September 12, 2025), which runs `claude-opus-5-5` from Python, notes that when detailed files such as CSVs are also available, the agent may read those more granular files to answer precisely. The tutorial calls this expected, and desirable in production systems, where agents should find the best data source.